# Troubleshooting: a Claude Code plugin's language server or monitor isn't running as expected

These entries cover two long-running plugin components: LSP servers, which provide diagnostics and code navigation, and monitors, which are background shell commands whose output Claude receives as notifications.

**LSP tool calls return `is still starting`.**
The server has no `startupTimeout`, and startup has run past `requestTimeout`. Until the server is ready, calls fail instantly with that error. To fix it, raise `requestTimeout` in the `.lsp.json` or `lspServers` entry above the time the server needs to answer the initialize request. The default is `60000` milliseconds. Keep `startupTimeout` omitted.

**The language server stopped and never came back.**
Look for `startupTimeout` in the entry. When the server misses that limit, the pending request fails and Claude Code shuts the server down, then tries again on the next request. Retries are capped by `maxRestarts` (default three). After the last one times out, or whenever `restartOnCrash` is `false`, only `/reload-plugins` brings the server back. For a slow server, remove `startupTimeout`.

**A monitor never starts in a scripted run.**
Plugin monitors are skipped in non-interactive mode with the `-p` flag.

**A monitor never starts on a cloud provider or with telemetry off.**
Check the Claude Code version. Monitors need v2.1.310 or later on Amazon Bedrock, Claude Platform on AWS, Google Cloud's Agent Platform and Microsoft Foundry, and also when `DISABLE_TELEMETRY` or `CLAUDE_CODE_DISABLE_NONESSENTIAL_TRAFFIC` is set. This minimum applies when feature-flag fetching is off.

**A monitor keeps running after the plugin was disabled.**
That is expected. Disabling a plugin partway through a session leaves its running monitors alone, and they end with the session.